`git diff --staged` is a read-only command, so Claude can run it in a Claude Agent SDK session with no matching entry in `allowedTools` (TypeScript) or `allowed_tools` (Python). An agent asked to commit staged changes can therefore look at them first even when its list holds only the commit entry:

```typescript
allowedTools: ["Bash(git commit *)"]
```